**Since grouping messages saves money, shouldn't I just pack as many comments as possible into each Claude moderation prompt?**

Bigger isn't automatically better. When you moderate several messages in a single Claude API call, larger batch sizes can lower costs, but they might also lead to a slight decrease in quality. The optimal size depends on your specific needs, and finding it might take some experimentation.

Try a few batch sizes on your own comments and compare the results, using metrics such as precision and recall, alongside the cost. As the batch grows, you might also need to increase `max_tokens` to accommodate a longer response, within the maximum number of tokens that your chosen model can output.